Someone whose job is reviewing feature risk, marketing claims or product launches does what Anthropic's claude-for-legal repository calls "the legal side of shipping." The plugin built for that work is `product-legal`. A person who starts its setup and finds that this is not their field is pointed to a different command, `/legal-builder-hub:related-skills-surfacer`. That pointer appears in the preamble of the plugin's cold-start-interview skill, which is shown before any interview question is asked.